A team running a tutoring app on Claude wants to enroll each school district it serves into its safeguards setup, and its signup script needs to call Anthropic. The engineer assumes each district's workspace needs its own credential and starts planning a lookup table of secrets.

That table isn't needed for onboarding. When a platform offers Enterprise Frontier Safeguards (EFS) to its customers, the onboarding calls are the user profile calls and the eligibility list calls that onboard a customer. These calls work with a credential for any workspace in the organization that carries the customers' traffic. The condition to check is the organization: the credential has to belong to a workspace inside the one that carries the districts' traffic. Messages API requests behave differently, since each one goes through the workspace its credential acts on.